**Q: After updating an org API key via the Claude API, where in the response do I see the user and workspace information?**

Look at three nested objects in the `BetaAPIKey` that the beta endpoint `POST /v1/organizations/api_keys/{api_key_id}` returns. In Anthropic's sample response, `created_by` holds an `id` and `"type": "user"`, `principal` holds `"type": "user_actor"` with a `user_id`, and `scope` holds `"type": "workspace"` with a `workspace_id`. The top-level `key_type` field is `"user"`. These values are from one sample key, and this excerpt shows them:

```json
{
  "created_by": {
    "id": "user_01WxYzAbCdEfGhJkMnPqRsTu",
    "type": "user"
  },
  "key_type": "user",
  "principal": {
    "type": "user_actor",
    "user_id": "user_01WxYzAbCdEfGhJkMnPqRsTu"
  },
  "scope": {
    "type": "workspace",
    "workspace_id": "wrkspc_01AbCdEfGhJkLmNpQrStUvWx"
  }
}
```